**No Cows plugin: which board management actions?**

There are six, and the plugin's listing in the Claude marketplace gives them in this order: claim, move, comment, label, propose and open a PR (a pull request). They apply to the no-cows board and are carried out through the no-cows MCP connector. Anyone using them should note the listing's warning that some of the plugin's tools post, publish, close, delete or change access on the no-cows board and in Forgejo.